A logistics company has three services that call Claude: a route checker on a model that refuses adaptive thinking, an old invoice matcher with a hard-coded reasoning allowance, and a new dispatch assistant. The team wants one rule for configuring reasoning.

Extended thinking, the deprecated Messages API setting that pairs `thinking.type: "enabled"` with `budget_tokens`, has two proper uses. One is getting thinking from a model that rejects adaptive thinking, which describes the route checker. The other is maintaining code that already sets a budget until it can be migrated, which describes the invoice matcher.

Everything else belongs on adaptive thinking, even when the model accepts both modes. So the dispatch assistant, if its model takes adaptive thinking, should use it, and the team adjusts effort there to control depth and cost.